The scope of a cost-optimization pass run with `/claude-api cost-optimize` follows a two-part rule. When the request names particular files or directories, those files or directories are the scope. When it names none, the scope widens to every place where the project calls the Claude API, which includes request builders, agent loops and batch jobs. Scope is one of three items established in Step 0, alongside the quality bar and the baseline cost per task, and it is stated at the top of the report.